**Running `claude-haiku-5-5` and `claude-sonnet-5-6`. Does Claude's refusals and fallback troubleshooting apply to them, or just to the Opus models?**

Both of your models are supported. Refusals and fallback troubleshooting, the set of fixes for declined requests and for retries on another model, lists twelve model IDs:

- Fable: `claude-fable-5-2`, `claude-fable-5-1`, `claude-fable-5`
- Mythos: `claude-mythos-5-2`, `claude-mythos-5-1`, `claude-mythos-5`
- Opus: `claude-opus-5-6`, `claude-opus-5-5`, `claude-opus-5`
- Sonnet: `claude-sonnet-5-6`, `claude-sonnet-5-5`
- Haiku: `claude-haiku-5-5`

Which models return a given refusal category, and which models can take over a refused request, are separate questions. Anthropic's refusal categories reference covers the first and its fallback models reference covers the second.